**Anthropic's guide to securing a Managed Agents deployment**

Anthropic's security guide for Claude Managed Agents (beta) serves two goals: it limits what agents can reach and do, and it protects your Claude API credentials. Its settings are ranked with the most important first. The order opens this way:

1. Where the agent runs
2. Network limits
3. Credentials kept in vaults
4. Restrictions on web search and web fetch
5. Approval of risky actions
6. The smallest tool set

Later topics include untrusted input, budgets, and session monitoring.